**What's it called when a Claude model stops getting updates?**

*There's a term for a model Anthropic no longer updates but hasn't scheduled for shutdown, right? I keep saying "deprecated" and suspect that's wrong.*

The word you want is Legacy. In Anthropic's model lifecycle, a Legacy model will receive no further updates and might be deprecated in the future. The "might" matters, since the label raises deprecation as a possibility only.

Deprecated is a separate state. A Deprecated model is still functional but no longer recommended, and Anthropic provides a recommended replacement and assigns a retirement date for it. If you're describing a model with a named successor and a migration deadline, say Deprecated. For a model whose updates have ended and whose deprecation is only possible, say Legacy.